**I thought a `settings.read` hook in a Claude Code mod only fires when some mod asks for settings. Is that all it covers?**

That's half of it. The hook does run when a mod calls `$.settings.read`, but it also runs when Claude Code reads settings for itself. The first of those runs happens when Claude Code merges the session's settings, after the session's mods have loaded. It then runs again whenever settings or loaded plugins change.

Running on Claude Code's own reads requires Claude Code v2.1.304 or later, so check your version if you rely on it. On a Team or Enterprise login or a managed machine, the built-in guard can also skip this hook in a mod you install or load with `--plugin-dir`.